"The better the model's reasoning, the more complex the tasks we can automate." This claim holds that the complexity of marketing work an agent platform can take on rises with the reasoning quality of the model behind it. It was made by Doug Tallmadge, who co-founded Gradial and serves as its CEO. Gradial executes the steps between a marketing brief and a live campaign for enterprise teams, and the remark appears in Anthropic's customer story about the company's work with Claude Opus 4.7.